On the client side, Anthropic's SDK examples for falling back after a refusal depend on registering middleware. On the server side they use a parameter instead, and someone searching a repository for the server-side version needs its exact name, which is `fallbacks`. Programs showing it are in the `examples/` directory of the Anthropic SDK repositories on GitHub, for every language except Rust.